**Workspace access when a cloud provider holds the controls**

A workspace groups resources inside an Anthropic organization, and admins ordinarily govern it by assigning members and workspace roles. Two platforms replace that mechanism. On Claude Platform on AWS and on Claude Models on Google Cloud (Anthropic managed), the provider's identity and access management (IAM) decides who can call the API in a workspace. Members and workspace roles aren't assigned there, not even in the Claude Console.

The two platforms differ in where a request names its workspace and in what a permission attaches to.

| | Claude Platform on AWS | Claude Models on Google Cloud (Anthropic managed) |
|---|---|---|
| Workspace named in | `anthropic-workspace-id` header | Base URL |
| Access granted by | IAM policies naming the workspace's Amazon Resource Name (ARN) | IAM roles on the Google Cloud project |
| Reach | That workspace | Every workspace in the project |

On AWS, a policy can grant or deny access to a single workspace. An application that gives each customer a workspace can therefore limit each IAM principal to one customer's workspace. The Claude Console is the gap in this arrangement: a session spans the whole organization, and some Console pages bypass IAM checks.

On Google Cloud, workspaces in a project keep resources apart without restricting who can read, use or manage them. Resources that certain people or services must not reach belong in a separate project, and a separate workspace doesn't substitute for one. Every project has its own Anthropic organization, so each project needs the account setup repeated from step 2 (enabling the services).